**Environment keys and cloud platforms**

An environment key, generated in the Claude Console, authenticates a self-hosted sandbox worker to its queue in Claude Managed Agents (beta) on the Claude API. These keys don't work on Claude Platform on AWS or on Claude Models on Google Cloud (Anthropic managed). On those two platforms the worker, which is the process running tool calls on your infrastructure, presents the platform's credentials. Requests from your own machine do likewise, in place of a Claude API key.